The element template library of the claim-chart skill in Anthropic's claude-for-legal repository describes its own limits: "This library is not exhaustive; it covers the recurring ones." It supplies baseline element lists for common civil causes of action and affirmative defenses, not for every count that might be pleaded. When a count has no template, the library directs Claude to map directly from the jury instruction, the statute, or the allegations in the complaint.